The cache read rate in Claude's prompt caching is a percentage of a model's base input price, and that percentage varies by model. The general rate is 10%. Claude Opus 5.6, Claude Opus 5.5, Claude Sonnet 5.6 and Claude Sonnet 5.5 charge 5%. Claude Fable 5.2, Claude Mythos 5.2, Claude Fable 5.1 and Claude Mythos 5.1 charge 2.5%. For Claude Opus 5.5, 5% of the $4 input price is $0.20 per million tokens.